**Q: I switched off "Use the internet while making files." That means Cowork's shell commands are completely offline now, right?**

A: Not completely. With **Use the internet while making files** off, the shell commands that Claude runs in a Cowork task's virtual machine on your computer can still reach `anthropic.com` and `claude.com` hosts. Those are the only ones, so package registries and `github.com` are out of reach.

That switch is the individual-plan name, found in **Settings > Capabilities**. On Team and Enterprise plans, the equivalent is **Allow network egress** in **Organization settings > Capabilities**, which the admin controls, and turning it off gives the same result. The switch governs shell commands; connectors, desktop extensions and local MCP servers generally aren't covered by it.